A mobile backend developer has to write down when a problem justifies waking someone. Error rates jump briefly during releases, and he doesn't know how to record that exception or where smaller oddities should go.

The `ONCALL.md` template in Anthropic's On-Call Kit holds paging criteria in a four-column table:

```
| Signal | Page when | Sustain | Exempt when |
|---|---|---|---|
| {{e.g. pipeline error rate}} | {{> N%}} | {{M min}} | {{known deploy window; see Deploy windows}} |
```

The criteria are written in plain English on purpose, so judgment clauses like "not during a known deploy window" are allowed. His release exception goes in the Exempt when column. Anything observed that does not trip the criteria is logged to `lessons.md` for the morning sitrep (situation report) instead, under rule 3 of the kit's `CLAUDE.md`.